For years, Nadia has kept her choir's schedules in an app registered under an old university email. Her Claude account uses a different address. The app now offers "Continue with Claude," and she is tempted to click it.

With Sign in with Claude (beta), the right choice depends on how the existing account was made. When the emails differ, as in Nadia's case, she should select "Use a different login," because continuing with Claude may create a second account. Anthropic can't merge two accounts, so if she ends up with duplicates she has to contact the app's team.

Had she created the account with Claude, "Continue with Claude" would sign her back in. Had it used the same email as her Claude account, the app might open that account or ask her to log in to it once. Each app decides.